**Why Claude speaks a given language, and what to use with a foreign-language speaker**

If Claude begins a spoken conversation in the language of the device, the reason may be that no voice language has been chosen yet for voice mode. If Claude keeps its language after the app's display language is changed, that is expected, because a chosen voice language is unaffected by that change. Asking Claude aloud to switch languages works in the middle of a voice conversation. A different need is speaking face to face with a person who uses another language; on a phone, the Claude feature for that is live translation.